**Q: What is Brisk Teaching? I saw it mentioned alongside Claude.**

Brisk Teaching is a connector for Claude, listed in the Claude marketplace on claude.com. Its listing says that it brings a teacher's classroom toolkit into Claude. The stated purpose is to turn a teacher's ideas into three kinds of output: interactive student activities, standards-aligned materials and teaching resources. In practice, the listing describes a teacher telling Claude what they need, after which Brisk builds the material in the teacher's account. The marketplace page for Brisk Teaching offers an "Add to Claude" option for adding the connector.